With the Message Batches API, Claude's PDF processing scales to high volume: many PDFs are handled in one request. The batch is processed asynchronously, so the call that submits it does not deliver Claude's analyses. The application checks the batch's progress and retrieves the results once processing has ended. In the Python SDK, the submitting call is `client.messages.batches.create`, and it takes a list of requests, each able to carry a PDF and a prompt.